**Q: What student documents does the math side of the `k12-lesson-differentiation` skill produce, and do they carry any teacher guidance?**

Anthropic's `k12-lesson-differentiation` skill, published in the GitHub repository anthropics/k12-teacher-skills, adapts an existing lesson into tiered versions. Its math reference file defines three student worksheet documents, with the ids `worksheet_group_a`, `worksheet_group_b` and `worksheet_group_c`. Group A is the below-grade-level tier, Group B the at-level tier and Group C the above-level tier.

None of the three carries teacher guidance. The reference tells Claude to leave teacher notes, look-fors and rationale out of the worksheets. Teacher-facing material goes in one separate differentiation plan (`id: teacher_plan`) that covers all levels. The skill names three hybrid per-level documents, each mixing teacher notes with student problems, as a specific failure mode.